`No such tool available` is the tool error Claude Code returns when a call made after resuming a session can't reach its MCP (Model Context Protocol) server in time. In a resumed session, Claude can call a tool from the saved conversation while that tool's server is still connecting. During the server's first connection attempt, Claude Code holds the call for up to 10 seconds and runs it once the tool is available. The error appears if the server doesn't connect in time.